# Worked example: one departure and two new hires on Claude Enterprise

Priya is the Primary Owner of a Claude Enterprise organization on the single Enterprise seat model. It has 30 seats, all assigned. This month Marco leaves, and Lena and Tom join.

**Marco's seat.** Priya removes Marco from the organization. His seat is now free to assign, but the organization still has 30 seats and the bill is unchanged, because removing a member doesn't reduce the total seat allocation. She gives the freed seat to Lena. A leaver and a joiner are normal team changes, which is the purpose of seat reassignment.

**Tom's access.** A manager proposes that Tom borrow Lena's login, or that the seat move back and forth between them. Priya declines both ideas. Every Enterprise seat belongs to one named individual, only that person may sign in, and sharing credentials or letting someone else use an account isn't allowed. The same holds for legacy Chat, Chat + Claude Code, Standard and Premium seats, and it also bars using a colleague's account to get around one's own spend or usage limits. Rotating one seat among active users isn't what reassignment is designed for, so Tom needs his own seat.

**Buying seat 31.** Priya has two routes. She can invite Tom and, since no seat is available, she will be prompted to purchase one. Or she can buy it first: she opens **Organization settings > Organization and access**, clicks "Manage" under **Total seats**, clicks "Add or change seats," enters 1, reviews the change and the prorated charge, and clicks "Confirm & purchase."